A search for the code behind the Python library that talks to Claude turns up several similarly named projects, and a student building a poetry-workshop assistant can't tell which is the real one to bookmark.

The Anthropic Python SDK lives on GitHub in the repository `anthropics/anthropic-sdk-python`, at https://github.com/anthropics/anthropic-sdk-python. The repository name differs from the package name: the package she installs is simply `anthropic`.

```bash
pip install anthropic
```

The SDK gives Python applications access to the Claude API, with synchronous and asynchronous clients and streaming, and it requires Python 3.10 or later. The same repository also hosts the v1 migration guide, which lists the breaking changes for anyone upgrading from a 0.x release, at https://github.com/anthropics/anthropic-sdk-python/blob/main/MIGRATION.md.